# Exercise: label each environment call with its permission

The calls below come from a project on Claude Models on Google Cloud (Anthropic managed), where every route needs one Google Cloud IAM permission. Name the permission for each line before reading the solution.

```text
1  POST   /v1/environments
2  GET    /v1/environments
3  POST   /v1/environments/{environment_id}
4  GET    /v1/environments/{environment_id}/work/stats
5  GET    /v1/environments/{environment_id}/work/poll
6  GET    /v1/environments/{environment_id}/work/{work_id}
7  POST   /v1/environments/{environment_id}/work/{work_id}
8  POST   /v1/environments/{environment_id}/work/{work_id}/heartbeat
9  POST   /v1/environments/{environment_id}/archive
10 DELETE /v1/environments/{environment_id}
```

## Solution

The ten calls touch all seven environment permissions. Line 1 needs `environments.create`, line 2 `environments.list`, line 3 `environments.update`, line 9 `environments.archive` and line 10 `environments.delete`.

Lines 4 and 6 only read the work queue's statistics and one of its items, so `environments.get` is enough. Listing the queue with `GET /work` uses that permission too.

Lines 5, 7 and 8 need `environments.processWork`, as do the `/ack` and `/stop` routes on a work item. Line 5 is a GET request, yet `environments.get` doesn't authorize it. Line 7 updates a work item, yet `environments.update` is a separate permission that doesn't cover it. Only the Admin and User roles hold `environments.processWork`.

## Follow-up

Would `environments.processWork` alone let a self-hosted sandbox worker run a session? It would not. The permission covers polling for, acknowledging, sending heartbeats for, stopping and updating work items. The worker needs others as well, for example `sessions.get` to read the session and its events, `sessions.update` to send tool results and `skills.get` to download the agent's skills. Either `roles/claude.user` or `roles/claude.admin` includes the full set.